**Q: So here's my puzzle. A customer told us flat out that they want a certain feature, but watching how they work, they never touch anything like it. How does Anthropic's synthesize-research skill handle that?**

It tells Claude to note the contradiction. The synthesize-research skill, in Anthropic's product-management plugin, describes this case: a participant says "I want feature X" while their workflow shows they never use similar features. The skill's reasoning is that what people do often differs from what they say they want, so it ranks behavioral observations as stronger evidence than stated preferences. Claude is directed to look for revealed preferences, which are the preferences that show up in a person's actual behavior rather than in their requests.